**Q: I'm new to memory stores on Amazon Bedrock. When I create a memory, how does the API know which store to put it in? Is there a field in the JSON body for that?**

The store is chosen in the URL, not in the body. The Claude API's beta Create a Memory endpoint on Amazon Bedrock has one path parameter, `memory_store_id`. It is a string holding the ID of the memory store in which to create the memory, and that ID has the form `memstore_...`.

```
POST /anthropic/v1/memory_stores/{memory_store_id}/memories
```

Put your `memstore_...` value where `{memory_store_id}` appears. The JSON body describes only the memory itself, through its `path` and `content` parameters. The memory object in the response also has a `memory_store_id` field.